**Q: Our sessions run on Google Cloud's Agent Platform, and `fastMode` has been sitting in our `settings` for a while. We're about to bump the TypeScript Agent SDK to 0.3.354. Anything to watch for?**

Watch both speed and billing. Version 0.3.354 of the Claude Agent SDK for TypeScript changed sessions on Google Cloud's Agent Platform that pass `fastMode` in `settings`: they run fast on Opus 5.6, which that release called the new default, and they bill at the fast mode price.

Since the trigger is passing `fastMode` in `settings`, review that setting before you upgrade. Keep it if you want fast Opus 5.6 sessions on Agent Platform at the fast mode price, and leave it out of sessions that should not be billed that way.